**Handoff note: reply modes in the on-call Slack channels**

You're taking over the scripts that manage our on-call channels through the Claude Tag API, a beta for Claude Enterprise organizations only. Reply mode, the setting for how Claude takes part in a channel, will surprise you in four ways.

First, `null` in a channel's JSON means only that nothing is stored; with `include_inherited` set to `true`, the source reads `default`. What Claude actually does comes from what people did. If a person picked a mode in Slack that never got stored, that mode is in force. If a person attached the channel to an on-call setup before Claude's first use, it can begin at `always_awake` (acts like `automatic` but doesn't stop reading the channel on its own), and that person is free to choose something else. When neither happened, Claude runs in `automatic`.

Second, a `null` can turn into a mode between two reads with no write from us. The usual explanation is a Slack choice made earlier, for instance before setup: it was applying all along, and the later read returns it.

Third, `always_awake` might not be available in a given channel. Writing it, or `thread`, where it's unavailable returns `400`, except when the channel already stores that same mode. A resend that succeeds on one channel therefore says nothing about whether a sibling channel will accept it.

Fourth, our writes aren't final. A responder who changes the mode in Slack or claude.ai replaces what we stored, and that holds in Claude Tag read-only mode as well.